Toolpath files at a CNC machine shop sit on a shop-floor server, so the developer plans to run the agent's shell commands there. He also wants the agent to call a steel supplier's pricing API while seeing only a stand-in for the real key.

These two wishes conflict in Claude Managed Agents. The stand-in arrangement is the `environment_variable` credential type, stored in a vault: the sandbox holds an opaque placeholder, and the real secret is substituted at egress, as the request leaves. That substitution requires Anthropic-managed egress. In a `self_hosted` environment the shop's own worker supplies and runs the file and bash tools, and `environment_variable` credentials are not supported there.

He must choose per workload. An agent that needs placeholder substitution runs in a `cloud` environment, on the container Anthropic operates. An agent that stays on the shop server cannot use this credential type.